Entering an Asana Client Secret during setup happens at a hidden TTY prompt, and that prompt needs a real terminal. For this reason the user, not Claude, has to execute the `claude mcp add` command that carries the `--client-secret` flag when linking Claude Code to Asana's V2 MCP server. The rule is written into `/asana-setup`, the setup command of the Asana plugin in anthropics/claude-plugins-official, which instructs Claude to print the command for the user and not to run it.